A physician moving into laboratory research has read widely and has dozens of ideas, yet cannot tell her department chair what she will do on Monday. The Parameter Fixation Strategy skill in Anthropic's bio-research plugin describes this as an under-constrained project, where the fixed choices are too few or too vague, and it gives four warning signs.

The project statement is incredibly broad, along the lines of "impactful work in...". The scientist feels paralyzed about where to start. Commitment gets avoided because the options seem infinite. There is no clear next experimental step.

If those signs describe her, the skill's remedy is to fix one meaningful constraint, such as a system, question, tool or application, and let the other choices float within that boundary.